Sharing one Claude user profile across several of your customers is ruled out once that profile carries a zero data retention (ZDR) eligibility mark, because the mark extends only to the customer you actually checked. Anthropic reads the mark as your word that eligibility was established the way your terms require and, if the terms call for records, that you have them available for a possible audit. Any customer you offer ZDR must be marked as eligible on their user profile.